# Decision guide: what to run before developing on the Anthropic Computer Use Demo

The Anthropic Computer Use Demo, found under `computer-use-demo` in the anthropics/claude-quickstarts GitHub repository, includes Docker build files, a computer use agent loop, Anthropic-defined computer use tools and a Streamlit app for interacting with the loop. Someone about to work on its code faces three questions.

**What does the setup script do?**
`./setup.sh` is the first command of the development workflow, and it has three jobs: configuring a venv (a Python virtual environment), installing the development dependencies, and installing pre-commit hooks. Building the Docker image is a separate command.

**Do I have to build the Docker image myself?**
No. The manual build is marked optional, and the development `docker run` command works with either of two images.

- To use your own build, run the command below and end `docker run` with `-it computer-use-demo:local`.

```bash
docker build . -t computer-use-demo:local
```

- To go without a build, end `docker run` with the other image name:

```bash
-it ghcr.io/anthropics/anthropic-quickstarts:computer-use-demo-latest
```

**Do I need to turn on reloading for the Streamlit app?**
Nothing has to be enabled, since Streamlit in this demo is already configured with auto reloading. The development setup combines that with mounting the repo inside the Docker container, so files can be edited from the host.

**Summary**

| Task | Action |
|---|---|
| venv, development dependencies, pre-commit hooks | Run `./setup.sh` |
| Local image `computer-use-demo:local` | Optional `docker build` |
| Streamlit auto reloading | Already configured |